To authenticate an upload of new Plugin files, a Claude Enterprise organization needs a credential that meets two conditions: it is an Admin API key, and it carries the scope `write:plugins`. That is the accepted credential for `POST /v1/organizations/plugins/{plugin_id}/versions`, the Create Plugin Version endpoint of the Claude Plugins API. The key can be sent in a header of this form:

```
Authorization: Bearer $ANTHROPIC_API_KEY
```